**Letting an overnight agent run without approving every command**

Priya maintains a data pipeline and has built an agent with the Claude Agent SDK to repair failing jobs overnight. Nobody is awake to approve each shell command or network request, but she does not want every action waved through unchecked either.

The permission mode named `auto`, known as auto mode, fits this case. A permission mode controls how the agent's tool calls get approved. In auto mode, a classifier model reviews actions such as shell commands and network requests before they run, and it allows or blocks each action that it reviews.

To move a session into this mode, Priya calls `set_permission_mode("auto")` in Python or `setPermissionMode("auto")` in TypeScript. Auto mode has model and provider requirements, so she first confirms that her model and provider qualify. The call fails while an unsupported model is active.